# Decision Guide: Four Severity Questions from `incident-investigate`

The investigation checklists of the `incident-investigate` skill, part of the claude-tag-oncall plugin for Claude Tag, offer four questions for estimating an incident's severity. They apply when the team's recorded levels give no answer or when a level has to be argued for, and they are asked roughly in the order below.

**1. How broad is the user impact?** Place the incident among five groups: everyone, a region or cohort, one customer, internal only, or nobody yet. Describe what people actually experience first, in terms such as "can't check out", and give the share affected after that.

**2. Is it growing?** The checklists hold that trend beats level. A failure rate sitting flat at 2% is a different problem from one at 2% and doubling every ten minutes. Read the last few data points, since the current value alone cannot show direction.

**3. Is data, money, or safety at risk?** If data is being lost, corrupted or exposed, if payments are being taken or missed wrongly, or if the incident has a safety or legal edge, it ranks high. That holds even when few users have noticed.

**4. Is there a workaround, and is margin left?** Urgency falls when users can retry or take another path, or when a temporary mitigation is holding. It rises when the system is running on its last replica, zone or provider, even while nothing is failing yet.

The first two questions concern the size and direction of the impact on users. The last two can raise the estimate for an incident whose visible impact is small or absent.